**Timezone conversion through an MCP server**

Time and timezone conversion can be offered to a Large Language Model (LLM) through the Model Context Protocol (MCP), whose servers let LLMs securely access tools and data sources. The official reference server with these capabilities is called Time. It is part of the current reference set, and its code is kept on GitHub at `modelcontextprotocol/servers` under `src/time`.